**How does Anthropic's pptx skill turn a deck into pictures I can look at?**

The pptx skill (`skills/pptx/SKILL.md` in Anthropic's GitHub repository anthropics/skills) converts a presentation into one image per slide for visual inspection. It uses four commands, run in this order:

```bash
python scripts/office/soffice.py --headless --convert-to pdf output.pptx
rm -f slide-*.jpg
pdftoppm -jpeg -r 150 output.pdf slide
ls -1 "$PWD"/slide-*.jpg
```

The first command makes a PDF from the deck, and the second deletes old slide images. The third renders the PDF pages as JPEG files, and the fourth prints the absolute path of each image. The `scripts/` path is relative to the skill's directory. These images are what Claude inspects in the skill's required visual QA step.